**Top-level `system` versus a system message**

The top-level `system` prompt of a Claude API request renders before the messages, so editing it invalidates the system and messages caches. The cache-preserving alternative leaves it untouched and adds the new instructions in `messages`, after the cached prefix:

```json
{"role": "system", "content": "..."}
```

No beta header is involved. Supporting models are Claude Opus 4.8, 5, 5.5 and 5.6, Fable 5, 5.1 and 5.2, Mythos 5, 5.1 and 5.2, Sonnet 5.5 and 5.6, and Haiku 5.5.